**Q: Can a cloned repo's Claude Code settings weaken our Bash sandbox, and can I block that?**

A repository's `.claude/settings.json` and `.claude/settings.local.json` can hold entries that loosen sandboxing. On Claude Code v2.1.285 or later, you can have some of them ignored. In managed settings, set `sandbox.enabled` to `true`, then make either change: set `sandbox.network.allowManagedDomainsOnly` to `true`, or set `sandbox.allowUnsandboxedCommands` to `false`. One is enough, though Anthropic's example policy makes both:

```json
{
  "sandbox": {
    "enabled": true,
    "allowUnsandboxedCommands": false,
    "network": { "allowManagedDomainsOnly": true }
  }
}
```

The `--settings` flag can also set `allowUnsandboxedCommands` to `false`, unless managed settings set it to `true`.